**Can't I just put my Zoom Video SDK key and secret in the Android app and have it create its own token? It would save me writing a backend.**

The guidance says not to. Zoom Video SDK session authentication is token-based and server-generated, and the Zoom plugin's Android Video SDK skill gives this instruction: "Keep token generation and key/secret handling server-side only." In the path the skill describes, your backend uses the Video SDK Key/Secret to generate a short-lived token, and the Android app joins a session with that token and a `sessionName`. A backend token endpoint is listed among the prerequisites, so the design includes a server from the start. The Zoom plugin is a partner-built Claude plugin in Anthropic's knowledge-work-plugins repository.